A transcript recorded by an agent in Claude Managed Agents goes away only when the developer removes it, because it belongs to a session and sessions are stateful. Even the session that runs a dream's pipeline is archived, not deleted, when the job reaches a terminal state, leaving its transcript available. Dreams, the research preview jobs that reorganize memory stores, are accordingly listed as ineligible for zero data retention (ZDR), other than for self-hosted Managed Agents under Legacy ZDR.